**What could trip us up when we add `user_profile_id` to our Claude requests on Amazon Bedrock? I'd rather hear the gotchas before launch.**

Three conditions apply to attributing Bedrock requests to user profiles, the records that represent your end customers.

The first is setup. Your AWS account must be linked to the organization that holds the profiles, either a Claude API organization or one on Claude Platform on AWS, before any ID is sent.

Coverage is the second. Only certain Bedrock models and endpoints take the ID, which travels as a top-level `user_profile_id` body field instead of the `anthropic-user-profile-id` header. Elsewhere it can return a 400.

The last concerns verification: a successful Bedrock response is no confirmation that the ID matches a profile.